The prototype worked well: an agent, built with Managed Agents on the Claude API, that sorts conference talk proposals submitted in Japanese, Korean and French. Now the event company wants production to run on Google Cloud, and the developer fears a rewrite.

Claude Models on Google Cloud (Anthropic managed) matches the prototype's multilingual coverage. It provides multilingual support for all models through the Messages API and through Managed Agents, the same two APIs as the Claude API, with the status Available for each. Support is always on in both APIs.

The name needs a careful check. Claude Models on Google Cloud (Google managed) is a different platform, and there multilingual support is listed only for the Messages API. For this agent, the Anthropic managed option is the Google Cloud platform that lists Managed Agents.